Join/start parameter mismatch and device/media state mismatch are two of the four failure domains, meaning categories of failure, that the Zoom plugin's Android Lifecycle Workflow names for the Zoom Meeting SDK. The guide ties the first to the meeting number, the passcode or the meeting type. It ties the second to permissions, the audio route or camera availability. The Zoom plugin is a partner-built Claude plugin for Zoom integrations, published in Anthropic's knowledge-work-plugins repository.